Marisol runs a small translation agency and built an add-on for Claude Code that works on her MacBook. Her colleague on a Linux laptop installs it, and the script it calls cannot be found.

Anthropic's plugin-structure skill, part of the plugin-dev plugin in the claude-plugins-official repository, lists four portability practices for Claude Code plugins. The first is to always use `${CLAUDE_PLUGIN_ROOT}`, the environment variable for paths inside a plugin, and never hardcode paths, because install locations vary by installation method, operating system and user preference:

```json
{
  "command": "bash ${CLAUDE_PLUGIN_ROOT}/scripts/run.sh"
}
```

The other three are to verify the plugin on macOS, Linux and Windows, to list the required tools and their versions, and to avoid system-specific features by writing portable bash or Python. Marisol would swap her `/Users/...` path for the variable and then work through the rest.